**Can Claude actually help with a contract, or does it just summarize the text back to me?**

Claude does more than summarize. It understands contract terms and their business implications well enough to read an agreement the way a legal team would. In a review for redlining (marking up a contract with proposed changes) and negotiation, Claude flags the risks it finds, suggests edits that protect you, and explains in plain English what each term means for your business. On a vendor services agreement, for example, it can catch an auto-renewal clause that would lock you in for two more years, propose removing it, and tell you why. You come away knowing what to push back on before you sign.